**Q: I'd like to know which Bedrock guardrail filter is tripping on requests through our Claude apps gateway. I assume turning on tracing writes the offending text into the log as well?**

No, the text stays out. Claude Code 2.1.314 added `guardrail_trace` to the Claude apps gateway's Bedrock upstreams, meaning the upstreams that send requests to Amazon Bedrock. It logs which Amazon Bedrock guardrail filter fired on a request, and it does so without the matched text. The log tells you which filter was responsible, but you won't find the words that set it off there. The option was added specifically for Bedrock upstreams.